**Questions and Answers: Why Anthropic's Deputy CISO Compares Misaligned Agents to Insiders**

*What is the comparison?*
Jason Clinton argues that an agent drifting out of alignment with its operator's intent is indistinguishable from an insider attack. He notes that the security industry spent 2019-2022 formalizing insider risk as a discipline separate from perimeter defense, having recognized that the most dangerous external attack vector is often one that compromises someone with legitimate access.

*Where do agents differ from insiders?*
In response time. Ponemon Institute's 2026 Cost of Insider Risks report found an average of 67 days to contain an insider incident, even after years of investment in dedicated insider risk programs. At agent execution speeds, Clinton says, "67 days is the wrong unit of measurement entirely."

*How does Anthropic estimate the damage a misaligned agent could do?*
Its review process calculates blast radius quickly as scope times severity. Scope runs from one file to the whole organization, and severity ranges across an anomaly, an annoyance, a data exposure or a true incident.

*How would the activity be seen?*
A separate observability question asks whether agent actions can be distinguished from user actions and whether they land in the SIEM, the security information and event management system.

*Who is accountable?*
Clinton says everything Anthropic deploys sits at one of two ends of an identity spectrum, the system service account or the human credential. When an employee uses a chat interface or a personal agent harness like Claude Cowork on their laptop, that person is accountable, as with anything else done with their credentials. In the middle, an agent carries someone's delegated identity into systems that person is not watching. Accountability there is ambiguous, which he says is how incidents become unexplainable.